**Q: What is Claude Code? Is it just a chat window for programming questions?**

It does more than answer questions. Claude Code is Anthropic's agentic coding tool. It understands your codebase, edits files and runs commands, and Anthropic describes it as helping you ship faster. The word "agentic" points to a class of tools that Anthropic's article "How to scale agentic coding across your engineering organization" distinguishes from basic code completion. Such tools understand broader context and handle multi-step tasks, and they can plan an approach and work through implementation details with less hand-holding than earlier AI coding assistants needed.